A custom tool is accepted for direct calls, yet the Claude API rejects the request once this setting is added to its definition:

```json
{
  "allowed_callers": ["code_execution_20260120"]
}
```

That setting opts the tool into programmatic tool calling, where Claude invokes it from code. One cause of the rejection is a reference cycle in the tool's `input_schema`, for example a `$ref` that leads back to the schema containing it. Programmatic calling does not allow such schemas, although direct calling does. The sign of this cause is a `400 invalid_request_error` with `Circular $ref detected` in its message.